**`context.callAgent`**

`context.callAgent<ResultType>()` is the `ActionContext` method that actions in Anthropic's Email Agent Demo use for AI-powered processing. Actions are one-click email operations written in TypeScript. The method takes an object with a `prompt` and three optional fields: `systemPrompt`, `tools` (for example `["Read", "WebSearch"]`) and `maxTokens`.

```typescript
const analysis = await context.callAgent<ResultType>({
  prompt: "Analyze this email and extract key info...",
  systemPrompt: "You are an expert at...",  // Optional
  tools: ["Read", "WebSearch"],              // Optional
  maxTokens: 2000                            // Optional
});
```